**Locating the scheduled time on a deployment run**

A Managed Agents deployment run, the stored record of one deployment execution, can carry a scheduled time such as `"2019-12-27T18:11:19.117Z"`. The example record keeps it under the key `scheduled_at`, next to a `type` of `"schedule"`:

```json
{
  "scheduled_at": "2019-12-27T18:11:19.117Z",
  "type": "schedule"
}
```

Both keys belong to the object that the Claude API's beta Get Deployment Run endpoint returns in the `trigger_context` field.